**The help desk asks which version is installed**

Marcus, an office manager who uses Claude Desktop on a Windows laptop, files a ticket about a display glitch. The IT technician asks for the exact app version. Marcus is ready to photograph his screen and retype whatever number he finds.

Claude Desktop shows its version in the **About Claude** window, and the way there depends on the operating system:

* **Windows**: click **Help**, then **About Claude**.
* **macOS**: click **Claude** in the menu bar, then **About Claude**.

Retyping is unnecessary, because clicking the version number copies it to the clipboard. Marcus opens **Help**, chooses **About Claude**, clicks the number, and pastes it into the ticket. This number is the desktop app's version; Claude Code in the Code tab has its own version number.